**Isn't the "talk to an attorney" part of the regulatory-legal plugin just boilerplate liability language?**

The skill itself says otherwise. In the regulatory-legal plugin from Anthropic's `anthropics/claude-for-legal` repository, the cold-start-interview skill has Claude tell non-lawyers, "This isn't a disclaimer." It describes its safeguards, namely research framing and pauses before legally consequential steps, as the plugin knowing a boundary. On one side is what it is good at: research, organization and structure. On the other is licensed legal judgment about your specific situation, which the skill says a tool can't give you. Its practical argument is about cost: "A few hours of a lawyer's time at the right moment is usually cheaper than the mistake."